Curative is a company that sells health insurance to employers. Members pay $0 copays and $0 deductibles for in-network care, on the condition that they first complete a Baseline Visit. Fred Turner (CEO), Isaac Turner (CTO) and Tami Wilson-Ciranna (President) founded it in 2020, and it did not begin in insurance: it started as a lab startup. By Curative's own internal estimates, that lab business ended up processing 10% of all US COVID-19 tests. The health plan followed in 2022.